An internal helpdesk bot reaches the company's ticket system through an MCP server, using the Claude API's MCP connector. The developer wraps every outgoing request in a helper that first measures its size with `messages/count_tokens`. Plain chat requests pass through the helper, but any request that touches the ticket system comes back with `invalid_request_error`.

This is expected behavior of Claude's token counting endpoint. The MCP connector is one of a few inputs that the Messages API accepts and the counting endpoint does not. A request that uses it can be sent to create a message, yet it cannot be counted beforehand. The helper should therefore branch: requests without the connector can be counted first, while requests with MCP servers go straight to the Messages API, whose response reports the tokens used in its `usage` object.